**I entered the wrong region in Connect storage. Can I just correct it and retest?**

Not in place. To change the AWS region or account ID for Enterprise Frontier Safeguards (EFS, in beta) customer-owned storage, delete the storage destination and connect a new one.

This check belongs to troubleshooting "Anthropic could not assume the verify role" in **Test setup** when your roles don't have fixed names, or the bucket has passed before. Confirm that the values you entered match where you deployed, and that the AWS setup completed with the dialog's file or values. A copy of the file from anywhere else can create roles under names that the test can't find. If you used one, delete the storage destination, connect a new one with a new bucket name, and deploy the dialog's file.